`<avoid_excessive_markdown_and_bullet_points>` is the tag around a sample prompt for minimizing Markdown in long-form content from current Claude models. Its opening paragraph sets the scope and the Markdown that remains allowed:

````text
When writing reports, documents, technical explanations, analyses, or any long-form
content, write in clear, flowing prose using complete paragraphs and sentences. Use
standard paragraph breaks for organization and reserve markdown primarily for `inline
code`, code blocks (```...```), and simple headings (## and ###). Avoid using **bold**
and *italics*.
````

Code formatting and simple headings survive, while bold and italics do not. Depending on the model, rules this strict can suppress structure that the content needs. Claude Fable 5.1, for example, already formats sparingly.